A technology consultant is preparing a talk on how mission-driven organizations pick an AI vendor and needs a case where the reasons were stated openly. The Patrick J. McGovern Foundation's Claude Enterprise case study supplies one. The foundation evaluated multiple AI models for Grant Guardian, its tool for reviewing nonprofit finances ahead of grant decisions, and chose Claude. One main driver was value alignment with Anthropic, which mattered to a philanthropy that focuses on responsible AI. The foundation particularly valued Claude's approach to data privacy. The reason lay in the tool's job: Grant Guardian would handle confidential financial documents and grant applications from nonprofits, so the foundation needed confidence in how its AI partner handled data. The consultant can present these points as the foundation's own selection criteria.